**Q: An old colleague's advice was "if long replies fail, just stop streaming." Is that the standard move on self-hosted Claude Managed Agents?**

That's the backup. When replies stream and only the long ones fail, start by turning off buffering in your model gateway. A buffering gateway holds the reply back, and once the hold passes `limits.stream_idle_timeout` (5 minutes by default), the server retries until the turn fails, with each attempt possibly billed.

Switch streaming off only when buffering can't be disabled. That route involves more changes: raising read timeouts on the gateway and its proxies to match `limits.model_call_timeout` (20 minutes by default), being on the `gateway` provider, and setting `inference.gateway.streaming` to `false`.